Errors at startup in a Zoom App often come down to one call. If the page is opened outside the Zoom client, that call throws, because the Zoom Apps SDK works only inside Zoom. If the app uses a capability that the call did not declare, an error is thrown as well. The method is `zoomSdk.config()`, which the `zoom-apps-sdk` skill in the Zoom plugin says has to run first with every capability listed. For compatibility with the client version, the skill advises checking `unsupportedApis`.